**Token rates for Claude Fable 5.2 next to Claude Fable 5.1**

Claude Fable 5.2 is the less expensive of the two models on both sides of a request. Its rates, in USD per million tokens, compare with Claude Fable 5.1 as follows:

| Model | Input | Output |
|---|---|---|
| Claude Fable 5.2 | $8 | $40 |
| Claude Fable 5.1 | $10 | $50 |

The newer model therefore charges $2 USD less for each million input tokens and $10 USD less for each million output tokens.